The Invoices feature of the Bonsai plugin for Claude supports three invoice types: one-off, recurring and subscription. Users can add line items to an invoice and bill the time they have tracked. Bonsai claims that invoices are ready as soon as the work is done. Its Claude marketplace listing gives "Invoice Acme for 10 hours at $150." as a sample request.